**Go: `RunToCompletion(ctx)`**

`RunToCompletion` accepts a context and returns two values, Claude's final message and an error. It belongs to the tool runner in Anthropic's Go SDK, a beta helper that runs requested tools and feeds the results back to Claude. `NewToolRunner` builds the runner from a `[]anthropic.BetaTool` slice and a `BetaToolRunnerParams` value. The tools `getWeather` and `calculateSum` are assumed to exist already.

```go
client := anthropic.NewClient()
ctx := context.Background()
// ...
runner := client.Beta.Messages.NewToolRunner(
	[]anthropic.BetaTool{getWeather, calculateSum},
	anthropic.BetaToolRunnerParams{
		BetaMessageNewParams: anthropic.BetaMessageNewParams{
			Model:     anthropic.ModelClaudeOpus5_6,
			MaxTokens: 1024,
			Messages: []anthropic.BetaMessageParam{
				anthropic.NewBetaUserMessage(anthropic.NewBetaTextBlock(
					"What's the weather in Tokyo? Also, what's 7 + 56?",
				)),
			},
		},
	},
)

finalMessage, err := runner.RunToCompletion(ctx)
if err != nil {
	log.Fatal(err)
}
```